The show scheduler at a planetarium is a desktop program that Claude Opus 5.5 operates for the staff. Its developer reports broken actions to Claude but answers "ok" when a click falls beyond the screen edge or a screen grab comes back empty, reasoning that those aren't real errors.

All three deserve an error result under the computer use toolset (`computer_toolset_20260801`) on the Claude API. A failed capture, coordinates outside the display bounds and an action that fails to run share one shape: a `tool_result` with `is_error: true` and a brief message naming the problem. Only the message differs. For the stray click, with wording of the developer's choosing:

```json
{
  "type": "tool_result",
  "tool_use_id": "<id>",
  "toolset_name": "computer",
  "content": "Error: Click coordinate is outside the display bounds.",
  "is_error": true
}
```

If more actions followed in that turn, they aren't run, though each is still answered.